Users should not have to re-type material they have already written, and an interviewer who makes them do so "has failed the first job of an interviewer." For that reason, any answer running past one sentence is requested with "Paste a link or a doc, or give me the short version," and recall from memory comes second. Handbooks, jurisdiction lists, matter portfolios, style guides, escalation matrices, playbooks and company descriptions are all presumed to exist in writing. The instruction is given to Claude by the cold-start-interview skill of the employment-legal plugin in anthropics/claude-for-legal.